# Design note: where write access matters to PR Steward

Write access to the GitHub repository comes up in several places when PR Steward in Claude Code decides whether to start on a pull request. Each place concerns a different person, and each has its own remedy.

**The commenter.** A `@claude steward` comment on github.com that receives no 👀 reaction has two things to check. One is whether the commenter has write access. The other is unrelated to permissions: the command needs a new comment, and an edit of an old one doesn't serve. Write access also comes up after an Owner moves a repository's **Steward** setting from **Manual** to **On** for a bot's pull request, because the follow-up comment should come from an account that has it. That move to **On** starts PR Steward on people's eligible pull requests too.

**The author.** PR Steward skips a pull request whose author lacks write access, and it skips pull requests from forks. On these you repair the failing checks and answer the review comments yourself.

**Whoever started the failed run.** This applies to bots' pull requests in public repositories. PR Steward doesn't start by itself if a person without write access may have started the failed check's run, or if it couldn't read the run's origin. Examples:

- The workflow runs on the `pull_request_target` event.
- The workflow runs on the `workflow_run` event.
- `github-actions[bot]` started the run.

This third case blocks only the automatic start, and a `@claude steward` comment gets PR Steward going.